A small architecture firm is handing a virtual machine back to another team. It is one of two Docker Compose hosts connecting Claude to the firm's project database, and nothing from that connection should keep running on it.

To stop a Docker Compose install of a Claude Enterprise MCP tunnel, go to its deployment directory, stop the tunnel client and remove the containers:

```bash
docker compose stop tunnel-client && docker compose down
```

Then remove any daily renewal of this install from the host's schedule.

Run `docker compose ls -a` to see whether other projects came from the same directory. If it shows any, repeat the stop command for each, adding `-p <name>` after both uses of `docker compose`:

```bash
docker compose -p <name> stop tunnel-client && docker compose -p <name> down
```

The tunnel and its connectors stay in place, served by the other host.